A low-code builder passes Claude API access on to the businesses that use it. Its retry logic has a fallback: when a customer can't be charged, resend the request at the builder's own expense. That fallback is refused each time it runs.

Anthropic has made this organization *limited to billing customers*, a restriction that it sets on some organizations that pass Claude API access on to their customers. Such an organization must bill every model request to a linked user profile, its record for a customer, through Linked billing, a beta feature of Claude Platform OAuth. Paying for a request itself isn't an option, and model requests that bill no profile are refused with `linked_billing_required`.

The builder should remove the fallback. It also can't use anything that is unable to bill a customer, such as Message Batches or Claude Managed Agents.